**Decision guide: which Claude limit controls exist on your platform or tier?**

Some tools for managing Claude limits depend on where your organization runs or which tier its traffic uses. A spend limit bounds monthly cost, and a rate limit bounds usage over a period of time.

**You want a rate limit on one workspace.** The Rate Limits API sets workspace rate limits programmatically and reads current limits for both the organization and its workspaces. On Claude Platform on AWS, plan without this control, since rate limits can't be configured per workspace there.

**You want a spend limit on the default workspace.** Two platforms don't offer it: Claude Platform on AWS and Claude Models on Google Cloud (Anthropic managed).

**You want more capacity on Claude Platform on AWS.** Find **Request higher limits** on the Rate limits page of the Claude Console. It handles rate limits and the spend cap alike. Access depends on the Console's Admin role plus the IAM actions `ListAccountRateLimitIncreaseRequests` and `CreateAccountRateLimitIncreaseRequest`.

**You want to track Priority Tier capacity.** Six response headers apply to Priority Tier only:

```
anthropic-priority-input-tokens-limit
anthropic-priority-input-tokens-remaining
anthropic-priority-input-tokens-reset
anthropic-priority-output-tokens-limit
anthropic-priority-output-tokens-remaining
anthropic-priority-output-tokens-reset
```

The `-limit` headers give the maximum Priority Tier input or output tokens allowed within any rate limit period. The `-remaining` headers give the tokens left before rate limiting, rounded to the nearest thousand. The `-reset` headers give the RFC 3339 time when the Priority Tier limit is fully replenished.